**Q: How long does a Zoom access token last, and what if the refresh fails?**

A Zoom access token expires after about 1 hour, according to the OAuth runbook in the partner-built Zoom plugin for Claude (anthropics/knowledge-work-plugins on GitHub). The runbook writes the lifetime as "~1 hour", so treat the figure as approximate.

For a failed refresh, the runbook says to handle it with a re-auth fallback, meaning the integration falls back to authorizing again. Both points sit in the runbook's check on token lifecycle handling, which also says to store the latest refresh token after each refresh.